Lena asked Claude for an anatomy explorer using the SVG files from the npm package `@ebi-gene-expression-group/anatomogram`. The app loads, the layout and tabs appear, but the space where the body should be is empty.

The cause is in the SVGs themselves: by default they style every element with `fill:none;stroke:none`, which makes the drawing invisible. The fix belongs in her prompt to Claude, which should give two instructions. First, apply default fills and strokes after the SVGs load and before any other styling. Second, remove the `visibility:hidden` attribute in JavaScript. She can write:

```
The SVGs style all elements with fill:none;stroke:none by default,
making them invisible. After loading, apply default fills and strokes
before any other styling. Remove the visibility:hidden attribute
in JavaScript.
```